A translation service shows "Something went wrong" whenever a customer comes back from the Claude approval page without finishing. Support can't tell who changed their mind and who hit a glitch.

Claude Platform OAuth, currently in beta, separates those cases in the `error` query parameter that `auth.claude.com` adds to the app's redirect URI:

- `access_denied`: the person either declined the request or isn't able to approve it.
- `server_error`: `auth.claude.com` failed while processing the request. The app should ask the person to try again.

The translation team can write two screens. For `server_error`, the screen invites another attempt. For `access_denied`, the wording must cover both possibilities, since that one value applies to someone who said no and to someone who can't give the approval. The accompanying `error_description` parameter arrives on the same redirect.